**Which Anthropic headers does the External Storage update call need? I know it's beta but not which flag to send.**

The Claude API's Update External Storage endpoint, `POST /v1/organizations/external_storage/{external_storage_id}`, takes two Anthropic headers. The first is `anthropic-beta`, an array of beta names. The second is `anthropic-version`, a string that is optional. Anthropic's example requests, both for `api.anthropic.com` and for Claude Platform on AWS, use these values:

```
anthropic-beta: efs-2026-10-01
anthropic-version: 2026-10-21
```

So `efs-2026-10-01` is the beta name you're looking for. Those examples also set `Content-Type: application/json` for the body that carries `display_name`, along with the authentication for the platform in use.